An editor at a regional newspaper asks how long it will take to tune the Claude-powered tool that tags and headlines incoming stories. The developer is tempted to multiply a few seconds per request by the number of eval cases and call that the answer.

For a hill-climbing loop, in which the app is changed and the eval rerun each round, wall-clock time is measured rather than estimated. The developer times a real run from start to finish and scales up from that figure.

The budget needs one more line. Each round also includes analysis turns, where a model reads transcripts and proposes the next change. Add a rough allowance for those turns. It is typically small relative to the cost of running the eval itself, so an approximate figure is enough, but it belongs in the budget shown to the editor.